A greeting card company submits 10,000 verse-writing requests to Claude in bulk. Two minutes later the developer notices that the prompt names the wrong holiday and looks for a way to edit the job in place.

The Message Batches API, which runs Messages requests asynchronously, allows no changes to a submitted batch. The route is to cancel it and send a new batch with the corrected prompt. Canceling in the Python SDK takes the batch ID:

```python
import anthropic

client = anthropic.Anthropic()

message_batch = client.messages.batches.cancel(
    "msgbatch_01HkcTjaV5uDC8jWR4ZsDV8d",
)
print(message_batch)
```

Cancellation may not be instant. The batch's `processing_status` first reads `canceling` and later `ended`, and the results might include verses that were processed before the cancellation.